A landscaper who signed up for QuickBooks recently asks Claude what to post this week and gets an error instead of ideas. According to the content-strategy skill in Anthropic's Small Business plugin, this happens because new QuickBooks users often skip the business profile setup, which covers the industry and the business name. When the skill tries to pull P&L (profit and loss) data without that profile, the QuickBooks connector returns a `profile_info_required` error. In the skill's bad example, it calls `profit_loss_quickbooks_account`, receives "Profile required," and leaves the user confused about what to do next. The skill treats this as a dead-end error that frustrates the user, and says pre-flight validation, meaning a check made before the data request, prevents the wasted time.